Grace mentors two junior developers at a logistics firm. They have been opening pull requests first and running automated review afterward, then fixing whichever finding looks easiest. She wants to give them better habits.

The tips that come with the `/pr-review-toolkit:review-pr` command, part of the PR Review Toolkit plugin, address both habits. They advise running the review early: "Before creating PR, not after". They also say to fix high-priority issues before lower-priority ones and to re-run the review after fixes, in order to verify that the issues are resolved.

One more tip applies when a developer already knows the concern: target specific aspects, the keywords that limit what is reviewed. A junior who only edited comments could run:

```
/pr-review-toolkit:review-pr comments
```